**Why not to put two keys for one host on the same Slack channel (Claude Tag)**

Being able to say which key Claude will use for a host is a reason to check how Claude Tag bundles overlap. Attach two bundles to the same Slack channel, each with a credential for that host, and no admin setting ranks them. The same holds for two on one workspace, or two on the **Slack** page. Neither the admin nor a security review can then tell which key acts. Because order within a scope isn't admin-configurable, overlapping credentials shouldn't be bound at the same scope.